Bito's IDE extensions bring Claude's capabilities into integrated development environments (IDEs), the editors in which developers write code. VS Code and JetBrains are the environments that Anthropic's case study on Bito names as examples. The case study presents the extensions as a way to make AI assistance available where developers need it without disrupting their established workflows.